Log first, feed second: that is the sequence Anthropic follows for a new Access Transparency event. At the point where the event qualifies for the Activity Feed in the Compliance API, its documented fields are serialized deterministically and added to the organization's beta transparency log, and the feed serves the event afterward. An entry may therefore sit in the log briefly before the feed shows it. The serialized entry is known as a leaf.